The founder of a homework help service is setting a subscription price. Claude will look up current facts online for students, and her cost spreadsheet has columns only for input and output tokens. The estimate is missing a line.

On the Claude API, the web search tool costs $10 USD per 1,000 searches. This fee is charged in addition to token usage, and the content that searches generate is billed at standard token costs.

Her spreadsheet therefore needs two parts. The first is the search fee: 20,000 searches in a month come to $200 USD, which is one cent each. The second is the token bill, which includes the search results because they count as input tokens. Real figures for both parts appear in each response's `usage` object, where `server_tool_use.web_search_requests` gives the search count.